To close a Xero month, Claude needs to know who each document is with, how much it totals, which GL account each line hits, whether it is split, whether it has attachments, and whether a bank line is matched. Those answers come from `contact.name`, `total`, `account_code`, `line_item_cardinality` (a value above 1 marks a split), `has_attachments` and the bank-line field `is_reconciled`. Draft documents do not count toward the close; the `status` field separates `DRAFT` from `AUTHORISED` (approved, unpaid), `PAID` and `VOIDED`. Anthropic's month-end-prep skill, in its Small Business plugin, lists these fields.